Which region a request to Claude on Google Cloud's Agent Platform belongs to is decided by the Google endpoint that receives it. This matters because a user profile's keys and buckets are configured region by region in the beta Google-managed data controls of the Claude API. Requests sent to the EU multi-region endpoint, or to a regional endpoint for a location named `europe-...`, fall under `eu`. Those sent to the US multi-region endpoint, or to a regional endpoint for a location named `us-...`, fall under `us`.